**Listing the sites where Claude can look but not write**

A zoo's Java developer is asked for a list of hosts where Claude may fetch data but not change anything. He filters the rules on `readOnly`, and the result isn't the list that he was asked for.

He filtered on the wrong thing. In the Claude Tag API, a beta limited to Claude Enterprise organizations, each domain entry (an allow or block rule in a Bundle) has a boolean `read_only`, spelled `readOnly` in Java and PHP and `ReadOnly` in C# and Go. It is `true` when the entry has a setting that the API can't set, so the API can't update or delete it.

The boolean is unrelated to Claude Tag read-only mode. It is also unrelated to the **Read-only** label in claude.ai, which describes an entry's allowed methods. For his list, he should inspect `methods` inside each allow entry's `match`.